**On-demand compaction on Claude Platform on AWS**

On-demand compaction returns a conversation summary when a request includes the `compaction` parameter. Claude Platform on AWS offers it in beta through the Messages API, using the `compact-2026-09-04` header. The supported models are Claude Fable 5.2, Claude Fable 5.1, Claude Fable 5, Claude Opus 5.6, Claude Opus 5.5, Claude Opus 5, Claude Opus 4.8, Claude Opus 4.7, Claude Opus 4.6, Claude Sonnet 5.6, Claude Sonnet 5.5, Claude Sonnet 5, Claude Sonnet 4.6, and Claude Haiku 5.5. No Claude Mythos model is on this list.